**Q: Tasks notifications come through a `subscriptions/listen` filter, so I add a filter field for pushed events too, right?**

No. The MCP Tasks extension does deliver `notifications/tasks` through a `taskIds` field in the `subscriptions/listen` filter, but Events works differently. In SEP-3415, the Model Context Protocol Events extension proposal created 2026-10-05, push delivery uses a dedicated `events/stream` request per subscription. Each push subscription has its own arguments, cursor, `maxAgeMs` (the time floor for replay), confirmation, gap signal, heartbeat cursor and termination error. Sharing one stream would bring back per-entry error routing and partial failure, while a dedicated request scopes all of that to one JSON-RPC request. It also lets a client add or remove a subscription without reopening a stream that carries other notifications.